To make the agent ARN portable across AWS accounts and regions, a fork assembles it from variables instead of literals:

```bash
--agent-arn "arn:aws:bedrock-agentcore:${{ vars.AWS_REGION }}:${AWS_ACCOUNT_ID}:runtime/${{ vars.AGENTCORE_AGENT_ID }}"
```

For this to resolve, `AGENTCORE_AGENT_ID` has to become a GitHub Actions repository variable, created under Settings → Variables → Actions. The literal `us-east-1`, in both the top-level `AWS_REGION` setting and the `--region` flag, gives way to `${{ vars.AWS_REGION }}`. LEARNINGS.md of Anthropic's archived riv2025-long-horizon-coding-agent-demo prescribes these edits for the workflow `agent-builder.yml`.